Thirty-two tool definitions go out with every request from a wedding planning app, covering venues, caterers, guest lists and budgets. Before changing anything, the developer wants published evidence on how much the token bill could fall.

The candidate is programmatic tool calling on the Claude API, which has Claude call tools from code in a code execution container (`code_execution_20260120` or later). Across production API traffic, requests with 10 to 49 definitions in the `tools` array typically save 20 to 40 percent of tokens with it enabled, and this app sits in that band.

In Anthropic's internal evaluations on a production Claude model, a 75-tool project-management agent benchmark showed roughly 38 percent fewer billed input tokens, with task accuracy unchanged.

Neither figure is a guarantee, because actual savings vary with workload shape. The developer should compare billed input tokens on the app's own traffic.